At a small accounting firm, Luis looks after a workflow on the Claude API that fills in spreadsheets. The file has to be saved with a keyboard shortcut, and he is unsure how two buttons pressed together are written.

Shortcuts go through the `key` action of the Claude API beta computer toolset. Its tool use block has `name: "key"` and an input of type `BetaComputerKeyInput`. The action presses a key or key-combination on the keyboard, and "+" combines modifiers with a key. The documented examples are "ctrl+s", "alt+Tab" and "ctrl+shift+Escape"; the last one joins two modifiers to a single key.

```json
{
  "type": "tool_use",
  "id": "save_1",
  "name": "key",
  "toolset_name": "computer",
  "input": {"text": "ctrl+s"}
}
```

The whole combination travels as one string in `text`, so Luis sees the save shortcut as a single call.